**Q: I treat my MCP server's configuration flags as minor tuning that doesn't change what the server can do. Anything wrong with that?**

Yes, that assumption is risky. Configuration flags in the Model Context Protocol (MCP) affect functionality, and two areas feel it most: server-initiated requests and streaming capabilities. A server-initiated request is one that the server starts, as in sampling, where the server requests a language model call through the connected client. Before changing a flag, check whether your server relies on either area. Recognizing these effects is one of the learning goals of Claude Academy's course "Model Context Protocol: Advanced topics," which is aimed at engineers building production MCP servers.